The cold-start-interview skill in the `product-legal` plugin of Anthropic's claude-for-legal repository requires a review step before Claude writes the practice profile, the plugin's configuration. Claude is to list every question that was skipped or answered with a placeholder and say: "Before I write your configuration, here's what's still open: [list]. Want to fill any of these now, or leave them as placeholders?" It must wait for the answer before writing. The skill forbids writing the profile with silent gaps.